**Finding Claude Tag sign-ins in CloudTrail**

*Our workloads run in us-west-2, and I see nothing there for Claude's role. A colleague found two events for what looked like one login. What's going on?*

Look in the US East (N. Virginia) region or in a multi-region trail, and give the event a few minutes to show up. You're searching for an `AssumeRoleWithWebIdentity` event on your role whose identity provider names `identity.anthropic.com/agents`.

With a Claude Tag AWS role connection, Claude signs in at `sts.us-east-1.amazonaws.com`, that region's Security Token Service endpoint. When that endpoint refuses the sign-in or doesn't respond, Claude can try again at the global endpoint, `sts.amazonaws.com`. That retry is why a single sign-in can appear as two events.